**Worked example: pricing Claude 3.5 Haiku at its December 3, 2024 rates**

Anthropic set two prices for Claude 3.5 Haiku on December 3, 2024, one for the standard model and one for a faster version running on the AWS Trainium2 chip.

- **Standard Claude 3.5 Haiku:** lowered that day to $0.80 per million input tokens and $4 per million output tokens across all platforms, namely the Anthropic API, Amazon Bedrock and Google Cloud's Vertex AI. Anthropic said the reduction was meant to make the model more accessible for a wide range of use cases.
- **Latency-optimized Claude 3.5 Haiku:** $1 per million input tokens and $5 per million output tokens in Amazon Bedrock, available at launch in the US East (Ohio) Region via cross-region inference.

Consider a hypothetical workload of 10 million input tokens and 2 million output tokens.

At the standard rate, input costs 10 × $0.80 = $8 and output costs 2 × $4 = $8, for a total of $16.

At the latency-optimized rate, input costs 10 × $1 = $10 and output costs 2 × $5 = $10, for a total of $20.

The faster version costs $4 more for this workload, a 25% difference that holds for input and output tokens alike. In exchange, Anthropic said latency optimization could deliver up to 60% faster inference speed without compromising accuracy. The feature was in public preview at the time, and Anthropic positioned it for general use cases, directing developers to the Amazon Bedrock console to get started.